Defining types for her agency's integration with the Claude API, a TypeScript developer reaches the field that says which part of an access grant a bucket verification failure concerns. She wants every value it can hold.

The field is `role` on `BetaExternalStorageFailedCheck`, the object in the Claude API's External Storage beta that describes one failed verification check. Seven names are listed: `ingest`, `maintenance`, `media_erasure`, `read`, `transcripts`, `transcripts_verify` and `verify`. The field can also be `null`, which it is when the check is not about a part of the grant.

The set is open, because new names may be added. A type that rejects anything outside those seven names and `null` could break later, so her code should accept an unknown name too. Each value is only a name and holds no data of its own.